Owen manages a landscaping company with six employees and juggles a different kind of chore every hour: a client email, a crew briefing, a follow-up question about yesterday's quote. He doubts that one piece of software could be useful across such scattered work.

Generative AI such as Claude, which creates new content on request, currently has three strengths that match his day. Versatility across tasks means the same assistant can take on the email and then the briefing. Conversational flow means Owen can go back and forth, refining a draft in ordinary language. Connecting to external tools means generative AI can be linked to other tools. He can start by opening a conversation with Claude for one chore, while remembering that these strengths come with limits, including hallucinations and knowledge cutoffs, so his review still matters.